**How to get started with `claude plugin eval`**

`claude plugin eval` is a command for evaluating a Claude Code plugin. The claude.com changelog lists its surface as CLI, the command-line interface, so the steps below happen in a terminal. The same entry places it under the Plugins feature and the Engineering department.

1. **Look at the options.** Adding `--help` to the command prints the options that it accepts:

```
claude plugin eval --help
```

2. **Run the evaluation.** The command runs the plugin's eval suite, its collection of evaluation cases, against Claude Code. The base command is shown here, and the help output from the first step is the place to find the options to use with it:

```
claude plugin eval
```

3. **Read the results.** A run returns its results as JSON and as an HTML report. The changelog describes those results as "scored, reproducible results".

4. **Use the scores to judge an edit.** After changing the plugin, run the suite again and compare the new scores with the earlier ones to see which way the change moved them.

Someone looking for the announcement among the claude.com changelog entries can recognise it by its three labels, which are Plugins for feature, CLI for surface and Engineering for department.